Should the conversation logs go in or stay out? A developer on a Claude-based grant proposal drafter guesses they are "probably huge", while a colleague guesses the opposite. Both have looked only at one results folder.

The last step of `/claude-api build-eval` replaces the guesses with measurements. Files and bytes under `.claude/hillclimb/<flow>/` are counted twice, once with `traces/` (the transcripts) and once without. The runner script and the input files are added to the count wherever they live, since they may sit outside that directory. In this project they are in a tests folder, which both developers had overlooked.

Each commit option then carries real figures: "N files, ~X MB" for the recommended commit without transcripts, and "M files, ~Y MB" for the one with them. The larger option is worth it only if the transcripts are evidence wanted in the repo.